**Near-miss review: a refused patch during the staging rehearsal**

*Context.* A team rehearsed moving self-hosted Claude Managed Agents sandboxes from Agent Sandbox `v1alpha1` to `v1beta1` on a Google Kubernetes Engine (GKE) staging cluster.

*What happened.* After switching the environments, the engineer ran the loop that re-stores every object in the cluster as `v1beta1`:

```bash
for type in sandboxes.agents.x-k8s.io sandboxclaims.extensions.agents.x-k8s.io \
  sandboxtemplates.extensions.agents.x-k8s.io \
  sandboxwarmpools.extensions.agents.x-k8s.io; do
  kubectl get "$type" -A \
    -o jsonpath='{range .items[*]}{.metadata.namespace} {.metadata.name}{"\n"}{end}' |
    while read -r namespace name; do
      kubectl -n "$namespace" patch "$type" "$name" --type=merge -p '{}'
    done
done
```

One patch was refused, and the message scrolled out of view. The engineer had already typed the next command when a colleague reread the output and stopped it:

```bash
kubectl patch crd sandboxes.agents.x-k8s.io --subresource=status \
  --type=merge -p '{"status":{"storedVersions":["v1beta1"]}}'
```

*What was at risk.* That command records `v1beta1` as the only stored version, and Kubernetes doesn't check that the re-store finished first. An object missed at this point can't be read or deleted once `v1alpha1` is gone.

*Changes to the production runbook.*

- One run of the loop is not the finish line. Fix the cause of each refusal and rerun until every line ends in `patched (no change)`.
- The loop reaches all namespaces, so confirm beforehand that other applications using Agent Sandbox have migrated their objects.
- Patch `storedVersions` after that, once per cluster, on four definitions: the one above plus `sandboxclaims`, `sandboxtemplates` and `sandboxwarmpools` under `.extensions.agents.x-k8s.io`. Omitting the patches is unsafe too, because later GKE versions then refuse new sandboxes.
- Require a second reader at the move's other warned action, the cluster upgrade. GKE can't go back to 1.35, which a rollback to release 0.16.0 or earlier needs.